A ferry operator's developer has a Lambda function that answers timetable questions through Claude Platform on AWS. It should touch the passenger-help project and nothing else, and so far only a code comment says so.

Two pieces make the rule real. First, each request states which workspace it is for in a header:

```
anthropic-workspace-id: wrkspc_01JwQvzr7rXLA5AGx3HKfFUJ
```

Second, AWS IAM (identity and access management) policies grant or deny access to a workspace by naming its Amazon Resource Name (ARN). A policy that names the passenger-help workspace's ARN controls whether the function's principal may call the API there.

These policies do not fully cover people working in the browser. A Claude Console session applies to the entire organization, and some Console pages bypass IAM checks, so the operator should weigh Console access separately from API access.